**Decision guide: a web Zoom Video SDK join has failed**

When `client.join()` throws, the Session Join Pattern in the Zoom plugin (a partner-built Claude plugin in Anthropic's knowledge-work-plugins repository) takes the text of `error.reason`, or of `error.message` if there is no reason, and looks for four words in turn.

| Text contains | Diagnosis in the example |
|---|---|
| `signature` | The signature is invalid, so regenerate the JWT. |
| `Session` | The session was not found, and the host may not have started it. |
| `password` | The password is invalid. |
| `Permission` | Permission was denied, so check camera and microphone access. |

Two of these words name arguments of the call itself:

```javascript
await client.join(topic, signature, userName, password);
```

The `signature` argument is the Video SDK JWT, a token supplied by the server. The `password` argument is the session password, which is optional. Of the remaining two, `userName` sets the display name, and `topic` is the session name, which has to be the same as the `tpc` value inside the JWT.

The pattern's prerequisites are also worth confirming. It expects Video SDK credentials obtained from the Zoom Marketplace and a JWT that is generated server-side. It also expects a modern browser, which it defines as Chrome 80 or later, Firefox 75 or later, Safari 14 or later, or Edge 80 or later. The package in use is `@zoom/videosdk`.